Some Linux hosts mount home directories with `noexec`, so Claude Desktop can't run its SSH remote session programs from a user's home directory there. The fix is to preinstall both programs, the remote server and Claude Code, on the host and have devices use them by setting `sshHostProgramsPreinstalled` to `true`. When an administrator later needs to find those preinstalled versions, whether current or old, the place to look is `/usr/libexec/claude-desktop-ssh`.